**Q: I want to feed my own audio into a Zoom Video SDK session on Windows. I assume `IZoomVideoSDKVirtualAudioSpeaker` is the class for injecting it?**

That's the wrong one. For audio injection, the Zoom Video SDK for Windows has `IZoomVideoSDKVirtualAudioMic`, the virtual microphone. `IZoomVideoSDKVirtualAudioSpeaker` is described simply as the virtual audio speaker. The Windows reference in the partner-built Zoom plugin (anthropics/knowledge-work-plugins) lists six virtual device classes, and three of them are marked for injection: the virtual microphone, `IZoomVideoSDKVideoSource` for video and `IZoomVideoSDKShareSource` for share content. Besides the virtual speaker, the group includes two preprocessing classes: `IZoomVideoSDKVideoSourcePreProcessor` for video and `IZoomVideoSDKSharePreprocessor` for share. Their capitalization differs, with `PreProcessor` in the first name and `Preprocessor` in the second.